**Q: Phases and timings for a middle school science lesson in `k12-lesson-plan-creation`?**

Grades 6–8 use six phases, as set out in the science reference of this skill from Anthropic's k12-teacher-skills repository:

1. Launch Phenomenon, 5–10 minutes
2. Investigation, 20–25 minutes
3. Argumentation Discussion, 15 minutes
4. Claim-Evidence-Reasoning Explanation, 10 minutes
5. Model Revision, 5–10 minutes
6. Formative Check, 5 minutes

The reference titles this band "Integrated, Quantitative, Formal Argumentation." Compared with grades 3–5, the investigation is longer (20–25 minutes rather than 15–20), an Argumentation Discussion takes the place of the Sensemaking Discussion, and the lesson closes with a Formative Check instead of an Exit Ticket.